**I'm mapping out an outbound dialing integration for Zoom Contact Center. I assumed campaigns, contact lists and DNC lists each sit under their own top-level path. Is that how it's laid out?**

No. In the Zoom Contact Center API all three share one prefix, `/contact_center/outbound_campaign/`, and they are grouped under a single tag, Campaigns, which has 21 operations. Below that prefix, `campaigns` holds the outbound campaigns, `contact_lists` holds campaign contact lists and the contacts on them, and `dnc_lists` holds the phone numbers on a campaign's DNC list. This layout comes from the Contact Center endpoint inventory in the partner-built Zoom plugin for Claude, which is generated from Zoom's official API Hub `paths` object.